**I'm new to `@zoom/rtms`, and the audio settings in the Zoom plugin's gap-filling recording example are mostly just the number 1. What format is it actually asking for?**

The values of 1 are codes for format choices. In the gap-filling recording example of the RTMS skill in the partner-built Zoom plugin (anthropics/knowledge-work-plugins), `codec: 1` selects L16 PCM audio, `sampleRate: 1` means 16 kHz, `channel: 1` means mono and `dataOpt: 1` requests the mixed stream. The fifth parameter, `duration: 20`, asks for audio in 20 ms chunks. The example sets all five through `client.setAudioParams` before joining:

```javascript
client.setAudioParams({
  codec: 1,          // L16 (PCM)
  sampleRate: 1,     // 16kHz
  channel: 1,        // Mono
  dataOpt: 1,        // Mixed stream
  duration: 20       // 20ms chunks
});
```